A project coordinator at a design studio keeps briefs, notes and spreadsheets in folders on her laptop. She has never written code, and she wants an assistant that can work with those files and carry a job through by itself. Claude Cowork is Anthropic's product for this kind of need. The user gives Claude access to local files and lets it complete tasks autonomously. Anthropic describes Cowork as agentic capabilities for non-technical knowledge work, which means Claude acts on a task for people whose jobs are not technical. At the venture capital firm Airtree, Partner Jackie Vullinghs said the accessible UI of Cowork made it easy for the team to onboard, where bringing everyone to the terminal had felt hard.